Two admins at different organizations can follow opposite sequences on Claude Platform on AWS and both be correct. One adds a bucket, then creates a workspace and picks the **Enterprise Frontier Safeguards** card during creation. The other creates the workspace without picking that card and adds the bucket later. What separates them in this beta setup is a Legacy Zero Data Retention (ZDR) arrangement: the first organization has one, and the second doesn't.